**HTTP connection defaults and conversion helpers in the Python SDK**

The values 1000 and 100 became the Anthropic Python SDK's HTTP defaults for `max_connections` and `max_keepalive_connections`, respectively, when version 0.22.0 raised them on 2024-04-04. Converting the SDK's data objects to a dictionary or to JSON got helper methods on 2024-04-09 in version 0.24.0, named `to_dict` and `to_json`. Two default HTTP client classes also shipped in 0.24.0: `DefaultHttpxClient` and its async counterpart, `DefaultAsyncHttpxClient`.